A cache breakpoint, the point in a Claude request marked with `cache_control`, only writes to the prompt cache when enough content precedes it. If the content up to that point is under the minimum length, the breakpoint doesn't write anything. The Claude Academy course "Claude with Google Cloud's Vertex AI" notes one consequence: tool schemas can be read from cache on their own only when the tools alone reach that minimum.